**Monitoring a virtual data room for new uploads**

Phrases such as "VDR updates" or "what's new in the data room" trigger the part of the Corporate Legal plugin that watches the VDR, or virtual data room, for newly uploaded documents. Uploads that match high-priority categories are flagged, and the status of the closing checklist is posted on schedule. The plugin's Claude marketplace listing attributes these tasks to the dataroom-watcher component.